Someone reading the Claude Compliance API feed (`GET /v1/compliance/activities`) to learn what a new Claude Code managed-settings profile contains will not find the settings document there. The creation record points to the contents by identifier and version only: a `cmsp_...` tagged ID in `profile_id` and the first version number in `current_version`. An `attestations` array may also be present. The type of this record is `org_claude_code_managed_settings_profile_created`.